**Does Claude know about the limits I set on an agent task, and will it obey them?**

It depends on the kind of limit, and there are two. A **stop** is enforced from outside the model, by your code or by the Claude API, and the model can't see it. `max_tokens`, a cap on calls per task and a task timeout are stops. A **signal** is a count the model can see and pace itself to, but nothing enforces it. A task budget, a last-call message and a display of elapsed time are signals. So visibility and enforcement come separately: stops hold without the model knowing, while signals inform the model without any guarantee that the task ends on them.